**Why the host's git sign-in isn't used for clones behind an Agent Proxy**

The git sign-in on the runner machine does not accompany an HTTPS clone when a Claude Code self-hosted runner (public beta, Team and Enterprise plans) operates behind a self-hosted Agent Proxy. The clone is sent through the Agent Proxy, and this holds unless the runner relies on Anthropic-managed git or on a `checkout` hook. To make the credential available for that clone, store it in a Claude Tag bundle rather than on the machine.